**Add Cell to Chat (Claude Code VS Code extension)**

Add Cell to Chat is a command for notebooks in the Claude Code VS Code extension. Running it puts three things in the prompt box, the field where you type messages to Claude: the notebook cell, the cell's text output or error, and an @-mention of the notebook. It has no keyboard shortcut, and it needs version 2.1.331 or later of the extension.